Signing keys for single sign-on tokens reach a self-hosted Claude Managed Agents server in one of two ways. The server can fetch them over the network, which involves the host in `issuer_url` and the host in the `jwks_uri` of the OpenID Connect issuer's discovery document. Where outbound traffic is restricted, allow both of those hosts. The other way removes all contact with the issuer: store the keys as a JSON Web Key Set file and put its path in the `jwks_file` field of the issuer's `auth.issuers` entry.